An aquarium's life-support team keeps tools for changing pump speeds and dosing schedules on an internal Model Context Protocol (MCP) server. The developer wrapping them for a Claude agent expects every call to ask first, because that is how MCP tools were described to her.

The expectation belongs to a different feature. In Claude Managed Agents (beta), the MCP toolset defaults to `always_ask`. A wrapped tool, served by a self-hosted sandbox worker, is declared as a `custom` tool, and custom tools default to `always_allow`. Its MCP origin does not carry the stricter default along.

The fix is to add a permission policy to each wrapped tool's declaration. The field is `permission_policy`; the Java and PHP SDKs spell it `permissionPolicy`, and the C# and Go SDKs spell it `PermissionPolicy`. A pump tool declared without one falls back to `always_allow`.